**Pairing notes: three edits in one maintenance window**

A Docker Compose deployment of self-hosted Claude Managed Agents needs three changes to risk detection, its session review feature. All three go in the server's settings file. A dot in a key marks a nesting level, a key joins the section of that name if one exists, and the change has to be applied afterward. (A Kubernetes deployment would place the same settings under `config` in its existing `server` block.)

**Edit 1: local time for Lisbon.** The daily check defaults to 6:00 AM UTC. The IANA zone in `console.timezone` governs both the check and the times printed in risk detection emails.

```yaml
console:
  timezone: Europe/Lisbon
```

**Edit 2: limit how long reviews are kept.**

```yaml
risk_detection:
  retention_age: 672h
```

Until now the key had no value, which is the default, so no review or past check was ever deleted. About a minute after this edit is applied, deletion starts. It can't be undone and carries on even with risk detection turned off. We rejected a shorter value: under `672h`, a server with `serve: true` written in the file won't start, and a server that offers the feature with `serve` unset uses `672h` instead while still deleting.

**Edit 3: fewer recipients.** A colleague who changed teams wants out, so an administrator takes her address off `mail.recipients`. One address is left. If that last person also opts out, the list must not be emptied, because the server doesn't start with an empty list. Stopping all email means removing the `mail` section.